**There's a spend limit GET with an ID in the path and another ending in `/effective`. What's the difference, for Claude Enterprise?**

They answer different questions. `GET /v1/organizations/spend_limits/{spend_limit_id}` needs the ID of a spend limit and returns that configured limit. `GET /v1/organizations/spend_limits/effective` takes no ID in the path and covers every current member of your Claude Enterprise organization. Each member's row holds the effective spend limit (the one that applies once inheritance is resolved), a `source` field naming the level it came from, and the member's period-to-date spend. To learn what each person is held to and how much they have used, call the `/effective` route. These are the two read endpoints on the spend limits resource of the Spend Limits API, and both need an Enterprise Admin API key with `read:spend_limits`.